**How to return custom tool output without stalling the session**

In Claude Managed Agents, a custom tool is one that your own process executes. The session announces the call with an `agent.custom_tool_use` event, and your `user.custom_tool_result` closes it, matched on `custom_tool_use_id`. Built-in and MCP calls follow a different pairing: `agent.tool_use` is closed by `agent.tool_result` (on `tool_use_id`), and `agent.mcp_tool_use` by `agent.mcp_tool_result` (on `mcp_tool_use_id`).

These steps follow Anthropic's Python reference loop, which needs Python 3.11 or later and `anthropic` 2.19.0 or later.

1. Create the async handle: `sessions = AsyncAnthropic(max_retries=10).beta.sessions`.
2. Write an `async` function, `call_tool`, that executes your tool, and wrap it so that a result is always sent:

```python
async def run(call) -> None:
    is_error = False
    try:
        text = await call_tool(call.name, call.input)
    except Exception as error:
        text, is_error = f"Tool failed: {error}", True
    await send(
        {
            "type": "user.custom_tool_result",
            "custom_tool_use_id": call.id,
            "content": [{"type": "text", "text": text or "(no output)"}],
            "is_error": is_error,
        }
    )
```

An exception becomes `Tool failed: {error}` with `is_error` True and does not stop the loop. Empty text becomes `(no output)`.

3. Make `send` a helper around `sessions.events.send(session.id, events=[event])` that handles `APIError`. It should raise on 401 or 403. It should wait 10 seconds and try again on 408, 409, 429, any 5xx, or a missing status code, which counts as 500. On every other status below 500 it should drop the event, since a retry cannot help, as with an archived session.
4. Start each `run(call)` as its own task in an `asyncio.TaskGroup`, as you do each approval prompt. A slow tool then does not hold up the other calls.

Make tools safe to repeat, because a tool that was running when the process died runs again.